Ngozi has a review agent that works well in a notebook, but she now needs it on a server where cron starts it and a monitoring tool watches the results. Her earlier attempt printed free-form text and exited cleanly even when the agent failed, so nothing ever alerted.

The Claude Cookbook scheduled repository reviewer ships a companion Python script, `scheduled_review.py`, for putting the Claude Agent SDK reviewer on cron. The script prints `VERDICT` lines and completion lines that she can grep from the log. For failures, it uses a narrow `except ResultError` path that exits non-zero, which gives her monitoring an exit code to act on. `ResultError` is a typed error that arrived in `claude-agent-sdk` 0.2.140, so the server needs that release or a later one, along with Python 3.11 or later.